**Moving from Helm to Docker Compose for our Claude Enterprise MCP tunnel. Is adding a route still a single edit?**

On Docker Compose it takes two files. With Helm, Argo CD, or `kubectl apply`, the route goes under `gateway.config.routes` in your chart values:

```yaml
gateway:
  config:
    routes:
      docs: http://docs-mcp.example.corp:8080
```

With Docker Compose, put the route under `routes` in `config/mcp-proxy.yaml`:

```yaml
routes:
  docs: http://docs-mcp.example.corp:8080
```

Then list the same name under `servers` in `config/tunnel-client.yaml`:

```yaml
servers:
  - name: docs
```

The second edit is the one that people used to chart values need to remember. In either deployment, apply the change to the running tunnel stack afterward.